The customize skill in the regulatory-legal plugin of Anthropic's claude-for-legal repository gives examples of downstream effects to explain to the user. Adding a regulator to the watchlist means that `/reg-feed-watcher` will sweep that regulator on its next run and that `/policy-diff` will accept inputs from the regulator's rulemaking feed. Adding a policy to the library means that `/policy-diff` will include it when matching new rules against the library, and that the comment tracker will tag comments affecting that policy.